**Adding, changing or deleting one key on an agent**

Array fields such as `tools`, `mcp_servers` and `skills` are overwritten in full when a Claude Managed Agents (beta) update includes them. One field works key by key instead. Sending a new key adds it, sending an existing key changes its value, and saying nothing about a key keeps it. Removal therefore needs an explicit `null` as the key's value, as in this update body. The field with this behavior is `metadata`.

```json
{"metadata": {"team": null}}
```